If a member of a Claude Enterprise organization belongs to a group with a custom role assigned but their access hasn't changed, check their member role. Anyone set to User, Admin, or Owner gets permissions from that role itself rather than from custom roles. The permission sets attached to the group reach a member only when that member's role is set to "Custom."